**Evaluating Claude Managed Agents. Where does it stand on zero data retention and HIPAA, and how long do session transcripts live?**

Claude Managed Agents (`/v1/agents`, `/v1/sessions`, `/v1/environments`) isn't HIPAA eligible, and in general it isn't eligible for zero data retention (ZDR). The one ZDR exception is self-hosted Managed Agents under Legacy ZDR. These rules extend to every Managed Agents sub-feature. Sessions are stateful resources, and a transcript persists until you delete it. Availability can also be narrower: under Enterprise Frontier Safeguards (EFS ZDR, in beta), or with Anthropic Human Review turned off, Anthropic's Claude Managed Agents service runs sessions only in some workspaces.